# Troubleshooting: package installs and page fetches fail in Cowork (Claude for Government)

**Symptom.** A member using Claude Desktop on Claude for Government asks Claude to install a package during a Cowork task, and the install fails. Web page fetches fail too. The member saw no approval prompt for either action.

**The missing prompt is expected.** Shell commands in Chat and Cowork run without asking because they execute inside the sandbox virtual machine. Page fetches also run without a prompt in both, and they are checked against the egress allowlist. One version exception exists: in Chat on Claude Desktop versions earlier than 2.110.0, every shell command prompts.

**Likely cause.** The egress allowlist, which limits outbound network access, is empty or has never been set. In that state, package installs and page fetches from the governed tools fail. On Claude Desktop versions earlier than 2.37337.0, those tools can still reach the Claude for Government service address and, where a **Telemetry endpoint** is set on the Config page, that collector's host.

**Fix.** An administrator adds hosts to **Allowed network hosts** on the Config page. An entry can be an exact hostname, a wildcard pattern such as `*.example.com`, or `*`, which allows all outbound traffic.

**Check that this list is the right control.** It applies to:

- Cowork shell commands and package installs in the sandbox virtual machine
- sandboxed shell commands in Code sessions on macOS and Linux
- the host-side web fetch tool in Chat and Cowork

Web search and connector traffic fall outside it, so editing the list won't repair a failure in either. Web search routes through the Claude for Government service.